Academic validation, restoration work and cultural preservation were the purposes Holly Tang and Austin Burgess had in mind when they began reconstructing Tang Dynasty architecture and the spire of Notre-Dame in 3D. In their models, each component can be clicked to reveal the origin of that detail and the reason for its placement. They call this link from source material to verified model an "evidence chain," and it is a feature of Tekton, their project at the Claude Opus 4.8 Build Day hackathon.